# Questions and answers: flagged message reads on AWS and Google Cloud

These answers apply to the Safety Cases API on two platforms: Claude Platform on AWS and Claude Models on Google Cloud (Anthropic managed). The API is part of the Compliance API. It lets an organization's tools find the Safety Cases that Anthropic sends, read the flagged messages in them, and respond.

**Is the API generally available here?**
No. Its status is beta on every model. Messages API support is in beta for all models on both of these platforms, and on the Claude API as well.

**Can we fetch any message that our organization sent?**
Only a message that one of your Safety Cases lists is readable.

**A listed message was sent with a user profile. How do we see it?**
The API can't read it on these platforms. Check whether the workspace has a Case bucket. If it does, use the Transcript file for that message in the bucket.

**Would adding `anthropic-user-profile-id` to the request unlock that message?**
It would not. On AWS and Google Cloud, any message read that carries this header fails, so omit it from all reads, whatever the message.

**How fast can we read?**
The ceiling is 40 message reads per minute, and it applies to the organization. Reads above it return a 429 error.

**We have 100 flagged messages to save. What does that ceiling mean in practice?**
They don't fit into one or two minutes' allowance, so spread them over at least three minutes. If several workers read for the same organization, their requests count toward the same 40, so pace them together. Start as soon as the Safety Case arrives, because flagged messages expire.